Every label prints as `None` in a brewery's cost summary, because the Python script looks for `cost_code` at the top level of each row's group. The request itself is fine: a Usage and Cost Analytics API cost report grouped by `tags.claude_apps[cost_code]`, which counts tagged projects, chats and sessions.

The value sits three levels down. A row's `group` holds `tags`, then `claude_apps`, then the tag key:

```json
{ "tags": { "claude_apps": { "cost_code": "CC-4410" } } }
```

With `rows` returned by `client.beta.organization.analytics.cost.list` in the Python SDK, the loop reads it like this:

```python
for row in rows:
    tags = row.group.tags or {}
    cost_code = tags.get("claude_apps", {}).get("cost_code")
    print(f"{cost_code}: {row.cost.amount} cents")
```

If the brewery's tag has another key, it replaces `cost_code` and `claude_apps` stays. One row still represents usage with no value. Reports with chat and session tags are in beta for eligible Claude Enterprise organizations.